**Model configuration is fixed during a session**

The model configuration of an agent in Claude Managed Agents (beta) includes its `inference_geo` pin, and none of it can change in the middle of a session. There are two moments for handling the pin. It can be set when the agent is saved. It can also be set or cleared for one session only, by passing a `model` override while creating that session.